**The subagent axis**

The subagent axis appears in a measured latency search, an eval-based comparison of speed changes on the Claude API, whenever the task runs subagents. Their model and their effort level are varied separately from the main model's and are searched by the same method. The cost limit per task is checked against the whole configuration, which takes in the main model and the subagents together.